**Q: Since Managed Agents sessions live at Anthropic, restarting the server in the copilot-kit-ag-ui quickstart should resume my conversations and tidy up old sessions, correct?**

A: Neither happens. The copilot-kit-ag-ui quickstart (anthropics/claude-quickstarts) tracks which chat thread belongs to which session with the default store of the `@ag-ui/claude-managed-agents` adapter, which is bounded and in-memory. A server restart therefore starts fresh sessions, and the old ones are not deleted.

`index.ts` wraps that store only to log each new session's Console trace URL. The quickstart describes the arrangement as "Fine for a demo, not for production". When persistence matters, the adapter accepts a persistent `sessionStore`.